**Adding a credential to a Claude Tag bundle and listing its credentials**

Putting a new credential on a Claude Tag bundle and seeing the credentials it already has both start from the bundle's ID. The path is /v1/organizations/claude_tag/bundles/{bundle_id}/credentials, where POST adds one and gives back `BetaClaudeTagBundleCredential`, and GET gives back a cursor page typed `BetaClaudeTagBundleCredentialsPageCursor`. The Anthropic TypeScript SDK names these beta calls `create` and `list` on `client.beta.organization.claudeTag.bundles.credentials`.

```typescript
const { credentials } = client.beta.organization.claudeTag.bundles;

await credentials.create(bundleID, { ...params }); // POST
await credentials.list(bundleID, { ...params });   // GET
```